**Q: I just became an organization owner in Claude for Government. Where do I go to give my members extra tools and skills?**

Go to **Settings > Config** in the admin portal, where two cards handle this. Plugins and skills are added on the **Plugins** card, and connectors are added on the **Connectors** card. A plugin is a package that changes how Claude works, while a connector gives Claude access to another service. Skills go on the **Plugins** card too, since an uploaded skill is added as a plugin. Both tenant administrators and organization owners use these cards in Claude for Government to deliver plugins and connectors to the members they manage.